Hand-written code that requests page one, then page two, then page three is unnecessary when you call a Claude API list method from PHP. Pagination still happens, because list methods in the Claude API are paginated, but the Anthropic PHP SDK makes the successive requests for you. The feature responsible is the auto-paginating iterator supplied with each list response, used here through `pagingEachItem()` on a list of message batches from the beta namespace:

```php
$client = new Client();
$page = $client->beta->messages->batches->list(limit: 20);

foreach ($page->pagingEachItem() as $batch) {
    echo $batch->id, PHP_EOL;
}
```